**Anatomy of a Template: Claude's Competitor Analysis Prompt, Input to Output**

A prompt that shows Claude a sample of the desired output can be stored once and refilled with new data. Anthropic's market-intelligence example has this form:

```text
As a Market Intelligence AI, your task is to analyze data about our competitors. Here is our competitor data:
<data>
{{DATA}}
</data>

Output following this example format:

<competitor>
  <name>Rival Inc</name>
  <overview>A 50-word summary.</overview>
  <swot>
    <strengths>- Bullet points</strengths>
    <weaknesses>- Bullet points</weaknesses>
    <opportunities>- Bullet points</opportunities>
    <threats>- Bullet points</threats>
  </swot>
  <strategy>A 30-word strategic response.</strategy>
</competitor>

Now, analyze AcmeGiant and AcmeDataCo using this format.
```

**The frame.** The opening sentence gives the role and the task together. `{{DATA}}` is a placeholder that marks where the competitor data belongs, and the `<data>` tags enclose it. The sample format comes after the data.

**The sample.** A `<competitor>` block has four children: `<name>`, `<overview>`, `<swot>` and `<strategy>`. SWOT stands for the four tags nested inside `<swot>`: strengths, weaknesses, opportunities and threats. The placeholder text carries instructions of its own. The overview asks for a 50-word summary, the strategy asks for a 30-word strategic response, and "- Bullet points" signals a list in each SWOT tag.

**The reply.** In the response that Anthropic shows for this prompt, Claude returned two `<competitor>` blocks and nothing else. The first characters were the opening tag, with no introduction ahead of it. Both blocks repeated the sample's tags in the sample's order, and all eight SWOT lists held three bullets each, although the sample named no bullet count.